**Model IDs that the advisor tool accepts, by family**

The advisor tool (Claude Platform, beta) supports these models:

- Fable: `claude-fable-5-2`, `claude-fable-5-1`, `claude-fable-5`
- Mythos: `claude-mythos-5-2`, `claude-mythos-5-1`, `claude-mythos-5`, `claude-mythos-preview`
- Opus: `claude-opus-5-6`, `claude-opus-5-5`, `claude-opus-5`, `claude-opus-4-8`, `claude-opus-4-7`, `claude-opus-4-6`
- Sonnet: `claude-sonnet-5-6`, `claude-sonnet-5-5`, `claude-sonnet-5`, `claude-sonnet-4-6`
- Haiku: `claude-haiku-5-5`, `claude-haiku-4-5-20251001`

Being listed is not sufficient by itself. The executor, which does the task, and the advisor, which guides it, must form a valid pair of models.